A developer building an internal deployment tool needs to parse the reply she gets after requesting a tunnel's secret, and she wants to define the data structure before writing the call.

The Claude API's Tunnels API answers `POST /v1/tunnels/{tunnel_id}/reveal_token` with a `BetaTunnelToken` object, which represents a tunnel's connector token. A 200 response has this shape:

```json
{
  "id": "id",
  "tunnel_token": "tunnel_token",
  "type": "tunnel_token"
}
```

The three fields are `type`, whose value is `"tunnel_token"`; `id`, a string that identifies the current token value; and `tunnel_token`, a string holding the connector token itself, to be treated as a credential. The Tunnels API is in research preview, needs the `anthropic-beta: mcp-tunnels-2026-06-22` header, and may change without a deprecation period.